**A weekend job that may not be needed**

The lone developer at a bike-share company has blocked out a weekend to write a go-between program. Its job would be to talk to the fleet's repair-ticket system, which already runs as an MCP server, and relay tool calls for a Claude-powered dispatcher app.

The MCP connector on the Claude API is meant for this case. MCP, the Model Context Protocol, is an open protocol for supplying context to language models, and the planned go-between is an MCP client. With the connector, an API user connects to MCP servers straight from the Messages API, so no client has to be built. Tool calling is among the features it supports, which covers the dispatcher's need to use the repair-ticket tools. One condition belongs in the project notes: the MCP connector is available in beta.